Tagging in claude.ai is the fallback for a classic project whose ID isn't available. The project tag endpoints (beta) need a project ID, which for a classic project comes from the spend CSV export, the Claude Enterprise Analytics API, or the Compliance API. When none of them yields the ID, a person who can edit the project can apply the tag in claude.ai itself.